Fine-grained tool streaming is used through the Messages API on Claude Platform. For that API, the feature's status is Available and its model coverage is all models. The feature streams tool inputs without server-side JSON buffering, and the fragments reach the client through the same streaming events that standard tool use produces. It is switched on per tool with the `eager_input_streaming` field.